A photo-archive service captions its museum clients' collections by submitting large jobs to the Claude API as batches. After moving to a workspace that uses the company's own storage bucket, a developer opens the bucket expecting the batch prompts and captions, and they aren't there.

This is how batches behave in a workspace with Enterprise Frontier Safeguards (EFS) on Claude Platform when the organization doesn't have Legacy Zero Data Retention (ZDR). The batches are accepted, but Anthropic stores their prompts and responses outside the organization's bucket. An organization that does have Legacy ZDR sees a different result: its EFS workspace refuses new batches altogether. Before routing batch jobs to an EFS workspace, the developer should find out whether the organization has Legacy ZDR, because that decides between a refusal and storage outside the bucket.